# Practice problems: Claude Enterprise MCP tunnel CA replacement

Each problem concerns replacing an MCP tunnel's certificate authority (CA). A tunnel can hold two CAs at most.

**Problem 1.** A team installed its tunnel with Kustomize. Which procedure does it follow?

*Answer.* It replaces the CA of its server certificate, using the Helm steps. Every `kubectl apply` or Kustomize install does.

**Problem 2.** A Docker Compose `setup` service carries `--ca-dir`. What was supplied?

*Answer.* A CA and its key (`caSecret` on Helm), so the team replaces its own CA.

**Problem 3.** Midway through a replacement, setup stops at the limit of two certificates. An engineer proposes going back to step one.

*Answer.* Reject the proposal. Make room, then pick up at **Run setup** with the old CA fingerprint from the records.

**Problem 4.** Two Docker Compose first hosts each use one of the CAs. Host A's CA expires sooner, and extra hosts were added to A. Host B's CA needs no replacement. What is the order of work?

*Answer.* Remove the hosts added to A, remove A's install, add it again without reusing a revoked CA, and stop. Had B's CA also needed replacing, A would be added only after that procedure's last step, since a new CA takes the room that the procedure needs.

**Problem 5.** A Helm tunnel's CA is already revoked and a connect token leaked. The applicable procedure uses a setup token. What changes?

*Answer.* Deploy the new connect token first, then follow the procedure for what was supplied, omitting the revocation of the old CA. An Owner still revokes the setup token, and the `tunnel-setup` Secret is still deleted.